**An organization plugin's skills don't show up in Code sessions**

When a plugin works in the Claude tab of Claude Desktop on 3P but its skills, commands, sub-agents, and hooks are absent from Code sessions, the way it was deployed may explain the gap. Code sessions load none of those four component types from plugins that were copied into the system-wide organization plugins directory, `org-plugins/`. Administrators who need a plugin in Code sessions should use a plugin marketplace for it.